A game studio's home-made token service signs everything with one shared secret. The studio now wants its chat-moderation worker to use those tokens to reach the Claude API, but every exchange is refused.

Workload Identity Federation (WIF) exchanges a JWT, sent as the `assertion`, for an Anthropic access token, and it accepts only asymmetric signatures from the RSA and ECDSA families: ES256, ES384, ES512, RS256, RS384, RS512, PS256, PS384 and PS512. Anthropic rejects the HMAC algorithms `HS256`, `HS384` and `HS512`, and it rejects `none`.

Switching algorithms is half of the fix. The JWT header must also carry a `kid` (key ID) matching a key in the issuer's JSON Web Key Set (JWKS), and tokens without `kid` are rejected. The studio could sign with ES256, for example, include that key in the issuer's JWKS, and write the matching `kid` into every token header.